**One child window per video, cleaned up on destruction**

A Windows app that shows Zoom Video SDK streams needs somewhere to draw each video and a way to release those videos afterward. The Zoom plugin in the partner-built folder of anthropics/knowledge-work-plugins handles both with one C++ object. Built from the parent window's handle and an SDK pointer, the object gives the local video and each remote video a separate child window. Destroying it unsubscribes everything. That class is `VideoCanvasManager`, declared with this constructor and destructor:

```cpp
VideoCanvasManager(HWND parentWindow, IZoomVideoSDK* sdk);
~VideoCanvasManager();
```

The destructor's body is a single call to `UnsubscribeAll()`.